Looking up projects, folders or credentials in an n8n instance from Claude involves a different tool for each. Credentials are listed with `list_credentials`. Folders are searched with `search_folders`, and projects with `search_projects`. The plugin that includes these three is n8n, available in the Claude marketplace at claude.com/marketplace/plugins/n8n with the description "Access and run your n8n workflows".